Marisol, a data engineer, often wants to approve a command and add "only against the staging table" in the same breath. So far she has approved first and typed a follow-up message afterward. Claude Code lets her attach that note directly to her answer on a permission prompt.

On most prompts, including those for Bash, PowerShell, file, and MCP tools, she moves to **Yes** or **No** and presses `Tab`. A comment field opens on that option, and what she types goes to Claude along with her decision about that single action.

Some places have no field. WebFetch prompts and browser prompts do not offer one. The options that allow an action for the rest of the session, or that save a rule, do not accept a comment either, so she needs the plain **Yes** or **No**.